**Which header takes the ant access token?**

*Have an access token from `ant auth login`. Calling the Claude API over plain HTTP. Where does it go?*

Put it in the `Authorization` header, using the bearer scheme. The header value is the word `Bearer`, a space, and then the token:

```text
Authorization: Bearer <token>
```

Replace `<token>` with the access token of your active `ant` CLI profile, which the command `ant auth print-credentials --access-token` prints. This placement applies to `curl` and to any other HTTP client you use for the Claude API. The `x-api-key` header is the wrong spot for this token, since it is reserved for API keys.